`VertexBackend` connects the Anthropic Java SDK to Claude Models on Google Cloud (Google managed). It ships in the `com.anthropic:anthropic-java-vertex` dependency, installed alongside `anthropic-java`. An instance comes from either `VertexBackend.builder()` or `VertexBackend.fromEnv()`. The `fromEnv()` form reads `CLOUD_ML_REGION` and `ANTHROPIC_VERTEX_PROJECT_ID`, and it uses Application Default Credentials.

```java
AnthropicClient client = AnthropicOkHttpClient.builder()
    .backend(VertexBackend.fromEnv())
    .build();
```